**Watching one agent improve a capability at a time**

To see what each added capability does for an agent, hold the task fixed and change one setting per run. An agent on `claude-sonnet-4-6` that begins by guessing at a pre-meeting briefing on a fictional company ends, at its fourth run, by searching data sources, delegating fact checks to a sub-agent and recalling preferences from last time. That progression, numbered Stage 0 through Stage 3, is the design of `01-guided-demo`, the guided demo of the Claude Agent SDK for Python in Anthropic's agent-sdk-workshop repository.